**Exact string, please: which beta header turns on the context-window stop reason, and for which models?**

The header value is `model-context-window-exceeded-2025-08-26`. Add it to Claude Messages API requests that target a model earlier than Claude 4.5. On those models, the header is what enables `stop_reason: "model_context_window_exceeded"`, the value reporting that Claude stopped because it reached the model's context window limit.

Claude 4.5 and later models don't need the opt-in, since the API can return this stop reason for them with no beta header. Whichever route produces it, the handling is identical: the response is valid, but the context window limited it, so treat it as truncated.